Users of a screenwriting app can rename a brainstorming conversation, shelve it, or erase it for good. The developer keeps a sidebar list in the app's own database and needs to know which notification corresponds to each button.

Each conversation is a session in Claude Managed Agents, whose webhooks are in beta under the header `managed-agents-2026-04-01`. Renaming changes a session property, as does updating its configuration, and produces `session.updated`. Shelving archives the session, which produces `session.status_terminated`. That same event also fires after an unrecoverable error, so it does not prove on its own that a user pressed the shelve button.

Erasing deletes the session permanently and produces `session.deleted`. Webhooks normally deliver only the event `type` and `id` and call for a `GET` to fetch the object. After `session.deleted` no session object remains, so the handler removes the sidebar row without fetching anything.